AI Social Hub by MakeBox is a plugin listed in the Claude marketplace. It connects an authorized CRM (customer relationship management) location, and its listing names five areas that the connection covers: social planning, contacts, conversations, calendars and deals. The CRM location being connected has to be an authorized one.